**Could someone show the Python for summarizing my first exchange while keeping the second one's thinking?**

Compact only the first two messages with the beta compaction feature, then rebuild the list. `client` is `anthropic.Anthropic()`, `history` holds both exchanges, and `SYSTEM` is your system prompt. Use identical settings on all calls, the earlier ones included:

```python
common = dict(
    model="claude-fable-5-1",
    system=SYSTEM,
    betas=["compact-2026-09-04", "thinking-binding-controls-2026-08-01"],
    thinking={"type": "adaptive", "block_binding": {"prefix_mismatch_behavior": "error"}},
)
summary = client.beta.messages.create(
    **common,
    max_tokens=16000,
    messages=history[:2],
    compaction={"type": "summarize"},
)
if summary.stop_reason != "compaction":
    raise SystemExit(f"No summary: {summary.stop_reason}")

history = [
    {"role": "assistant", "content": summary.content},
    *history[2:],
    {"role": "user", "content": "Which day should the release go out?"},
]
response = client.beta.messages.create(**common, max_tokens=8192, messages=history)
print(len(response.input_transformations or []))
```

A `stop_reason` other than `"compaction"` means you got no summary. The printed number counts dropped blocks, and 0 on a successful response means the kept turn's thinking held on Claude Fable 5.1.